Yuki has written Node.js scripts with `require` for years. In her first Claude Code add-on she also tried loading a helper file only at the moment it was needed, and validation reported `a dynamic import(); a hooks module imports its own files with an import declaration`.

The add-on is a mod, a Claude Code plugin (v2.1.287 or later) whose entry file is the hooks module. Claude Code runs static analysis on that source when it loads a mod, and `claude plugin validate` runs the same analysis from the shell. Two rules about modules apply to her code. Every file must be an ES module, using `import` and not `require`. Imports must also be declarations at the top of the file, because a dynamic `import()` fails with the message she saw. Yuki replaces both patterns with this form:

```javascript
import { name } from './file.js'
```